**Q: I've integrated with WorkOS before. For the Claude connector, I take it we set up one shared API key for the whole team?**

No, the WorkOS connector for Claude never uses a shared API key. It authenticates with OAuth 2.0, and Claude acts with your own WorkOS identity and permissions. Access is always scoped to what your role is allowed to do, so a request made through Claude carries the permissions of the person making it. Claude also operates only within a single WorkOS environment. The Claude marketplace listing puts it this way: "Claude acts with your own WorkOS identity and permissions, never a shared API key, and only within a single environment."